Seeing "is not in your organization's allowed models" while trying to enable fast mode in Claude Code means that fast mode would have switched the session to a model your administrators haven't permitted. Claude Code therefore declines to turn it on. The check compares the model the session would end up on with the `availableModels` allowlist, and it happens when you run `/fast`.